# Troubleshooting: the CLI emits `<claude-code-hint />` but Claude Code shows no install prompt

**Symptom.** A CLI writes the `<claude-code-hint />` tag to stderr to recommend its plugin, but the **Plugin recommendation** dialog never opens in Claude Code. Work through these causes; every check has to pass.

**The run is not interactive.** Only interactive terminal sessions prompt. With `claude -p`, inside a subagent run, or in hook command output, Claude Code strips the tag and shows nothing.

**The plugin is not eligible.** The tag's `value` must name a plugin that Claude Code can find in its local copy of an official marketplace. A plugin that is already installed, or that a policy blocks, is not offered.

**Analytics are off.** Look for `DISABLE_TELEMETRY`, `DO_NOT_TRACK` or `CLAUDE_CODE_DISABLE_NONESSENTIAL_TRAFFIC` in the environment. Sessions on a third-party provider such as Amazon Bedrock are also affected, because the automatic telemetry opt-out applies there. A session without analytics never prompts.

**A frequency limit was reached.** A session gets one prompt. A plugin gets one prompt ever, whether the user accepted or declined. A machine gets none after 100 plugins have been prompted for.

**The user opted out.** Choosing **No, and don't show plugin installation hints again** in an earlier dialog stops later prompts.

**The session is remote or unattended.** The workspace has to be local, not on a cloud or remote machine, and the session has to be attended. A session started with `--cloud`, a session serving Remote Control and an agent-team teammate are examples that never prompt.